A platform engineer reading sandbox activity expects to see an agent asking over and over whether its request for network access has been decided. NVIDIA's OpenShell Policy Advisor guide (v0.1.2) directs agents to a blocking call on `http://policy.local` instead of polling `/v1/proposals/{chunk_id}`:

```
GET /v1/proposals/{chunk_id}/wait?timeout=<seconds>
```

The call blocks on that proposal until the developer decides or the timeout expires. The default timeout is 60 seconds, and values are clamped to the range 1 to 300. If time runs out, the response is `status: "pending"` plus `timed_out: true`. If the proposal is approved, the response also carries `policy_reloaded: true|false`, which tells the agent whether the local sandbox has already loaded a policy containing the approved rule. An approval and a loaded rule are therefore reported separately.